**`/vendor-review` (Operations plugin for Claude)**

`/vendor-review` is a skill in the Operations plugin for Claude that evaluates a vendor. Its evaluation has three parts: a cost analysis, a risk assessment and a recommendation. It sits alongside `/risk-assessment` in the same plugin, but the two differ in scope, since `/risk-assessment` deals with operational risks while `/vendor-review` is centered on a vendor and includes cost.